# Worked example: a multi-shipment goods dispute in the claim-chart skill

Consider a hypothetical buyer suing a seller under a contract for goods delivered in several shipments. Counsel runs the claim-chart skill from the litigation-legal plugin in Anthropic's claude-for-legal GitHub repository:

```
/claim-chart --civil
```

**Framing.** Delivery in separate lots leads the skill to default to U.C.C. § 2-612, which it treats as the governing regime for installment contracts. Claude flags the choice so that the signer confirms that the installment characterization matches the contract's delivery structure.

**Standard applied.** According to the skill, the perfect-tender rule gives way to "substantial impairment of the value of the installment". Aggregate breach needs more: "substantial impairment of the value of the whole contract." The analysis is materially different from single-delivery breach under § 2-711 or common law.

**Ratings.** Each element gets a strength (`strong`, `moderate`, `weak`, `none`) and each cell a state (`supported`, `partial`, `disputed`, `gap`, `needs-discovery`). Suppose that impairment of one installment comes out `strong` and `supported`, while impairment of the whole contract comes out `none` and `gap`. The skill keeps the scale simple, since over-calibrated scores are noise, and directs attention to `weak` and `none` rows. The whole-contract row therefore goes on the gap list of elements with thin or no evidence.

**Reading the gap by posture.**

- For the plaintiff, thin elements defeat the complaint's plausibility (Iqbal/Twombly), the opposition to a motion for summary judgment (MSJ), or the case at trial, and they should be closed before the next motion.
- For the defendant, they are targets for an MSJ and a directed-verdict motion, because the plaintiff has to prove each element.
- Before discovery, they set priorities for the depositions, document requests and interrogatories that turn a gap into `supported` or confirm `none`.